Suppose no profile called `staging` exists in the latest Claude Platform `ant` CLI, and nothing is piped to the command as a key or token. Running `ANTHROPIC_PROFILE=staging ant models list` fails only when neither `ANTHROPIC_API_KEY` nor `ANTHROPIC_AUTH_TOKEN` is set. Running `ant --profile staging models list` fails regardless of those variables. A similar failure occurs if `staging` does exist but is signed out and holds no federation settings, when it is passed with the `--profile` flag.